AI Fluency for Scientists (beta) on Claude Academy shows the limit of asking Claude directly which option is best. After Claude has suggested five experiments, the learner types:

```
Of the experiments we brainstormed, which is the best to start with?
```

The course points out that the pick Claude returns is the likeliest answer and that it rests on assumptions the learner cannot see yet.